**Keeping Claude spans while another layer owns the headers**

At a ride-sharing company, a shared HTTP client library already adds trace context to every outbound request. The team building a driver-support assistant wants the Anthropic Python SDK to leave those headers alone but still report its calls.

Turning off the SDK's OpenTelemetry propagation does exactly that. The SDK stops sending trace context and baggage headers, and it keeps emitting spans:

```python
client = Anthropic(open_telemetry={"propagation": False})
```

Setting `ANTHROPIC_OPEN_TELEMETRY_PROPAGATION=false` is the environment-variable route. Propagation is on by default, and the option exists in every Anthropic SDK except C#.

Passing `open_telemetry` to the client overrides the `ANTHROPIC_OPEN_TELEMETRY*` environment variables as a whole, so any key left out of that dictionary falls back to its default even when its variable is set.